`/matter-intake`, from the litigation-legal plugin in Anthropic's claude-for-legal repository, states its purpose as keeping the portfolio comparable by putting every new matter through the same intake. Each file it writes has a role in that. Uniform rows in `_log.yaml` let the plugin's status skill roll matters up, the narrative in `matter.md` captures what the row can't, and the `history.md` file seeded at intake becomes the matter's event record.